`sandbox.idleTimeout` controls when an idle sandbox ends in self-hosted Claude Managed Agents on Kubernetes. The old default was `30m`. In releases after 0.15.0, an idle sandbox and its processes end after about 5 minutes unless you change the setting. If your agents leave processes running, restore the old value in every sandbox values file when you upgrade:

```yaml
sandbox:
  idleTimeout: 30m
```